`span.outcome_evaluation_start` is emitted in Claude Managed Agents (beta) when the grader, which scores the agent's work against the outcome's rubric, begins evaluating one iteration loop. Besides its type, it carries `id`, `outcome_id`, `iteration` and `processed_at`:

```json
{
  "type": "span.outcome_evaluation_start",
  "id": "sevt_01def...",
  "outcome_id": "outc_01a...",
  "iteration": 0,
  "processed_at": "2026-03-25T14:01:45Z"
}
```

The `iteration` field counts revisions from zero. Here `0` marks the first evaluation, and `1` would mark the re-evaluation after the first revision.